Marguerite starts a long migration in Claude Code and leaves for lunch. On her return she finds that it stopped early, waiting for her to approve a command. She would like to answer such prompts while away from her desk.

The `--channels` flag, introduced as a research preview in Claude Code 2.1.80 (March 19, 2026), allowed MCP servers to push messages into a session. Version 2.1.81 (March 20, 2026) added permission relay to it: channel servers that declared the permission capability could forward tool approval prompts to the user's phone.

Marguerite needs a channel server that declares that capability, and she starts her session with `--channels`. One limit affects her planning: version 2.1.83 (March 25, 2026) disabled `AskUserQuestion` and the plan-mode tools when `--channels` was active.